# Short essay: why the Compliance API Activity Feed is a poor content catalog

A developer who wants a list of "live content, with names, ranked by popularity" might try to derive it from the Compliance API Activity Feed: count views, subtract deletions, attach titles. Each of the three steps relies on something the feed does not provide.

Popularity comes first. `claude_chat_viewed`, `claude_file_viewed`, `claude_project_viewed`, and the other `claude_*_viewed` types fire whenever a Claude app loads the item from Anthropic's servers. Ten loads of one chat give ten entries, and none establishes that a person looked at it. The web, desktop, and mobile apps fetch at different moments, sometimes in the background, and may show a cached copy with no load at all. The totals differ by platform and track neither messages sent nor screens viewed.

Subtracting deletions fails next. A chat, project, or published artifact removed by the organization's retention policy leaves no `claude_chat_deleted`, `claude_project_deleted`, or `claude_published_artifact_deleted` activity. A cloud session removed because a user deleted a scheduled task leaves no `ccr_session_deleted`. The catalog would keep listing items that are gone. A similar silence affects settings: a default changed by Anthropic is never recorded.

Names require leaving the feed. The developer passes an activity's `claude_file_*`, `claude_proj_doc_*`, or `claude_artifact_version_*` ID to the matching metadata endpoint, authenticating with a Compliance Access Key that has the `read:compliance_user_data` scope. That route closes when the file, project document, or artifact has been deleted, and it is unavailable for any activity that carries no such ID.